When `ant beta:worker poll --on-work` or a custom poller has claimed a work item in self-hosted Claude Managed Agents (beta), you need a call that serves it and returns once the worker is done with the session. On the SDK's `EnvironmentWorker`, that call is `handle_item()` in Python, `handleItem()` in TypeScript and `HandleItem()` in Go. Matching `ANTHROPIC_*` variables fill in whichever of `work_id`, `session_id`, `environment_id` and `work_secret` you skip; TypeScript spells these `workId`, `sessionId`, `environmentId`, `workSecret`, and Go spells them `WorkID`, `SessionID`, `EnvironmentID`, `WorkSecret`. Serving sessions without end, as they come in, is `run()` (Go: `Run()`).